**Why an approach without meaning finds the exact item**

A product lead at a furniture retailer doubts her engineer's plan. The support assistant already searches by meaning, and she can't see why plain word counting would do better at finding a passage with a specific model code.

The plan uses BM25 (Best Match 25), a popular lexical search algorithm for RAG (retrieval-augmented generation) systems. The Claude Academy course "Building with the Claude API" gives reasons why it excels at exact matches:

- It gives higher weight to rare, specific terms.
- It ignores common words that don't add search value.
- It focuses on term frequency rather than semantic meaning.

In "how do I assemble" plus a model code, the code is the rare term, so passages that contain it are prioritized. BM25 joins the semantic search and doesn't replace it: both run in parallel, and the results are merged.